**Queued and Failed sessions after a hook fix**

**Queued** and **Failed** sessions recover differently once a faulty `spawn-runner` hook, the script that starts on-demand runners in a Claude Code self-hosted environment, has been corrected. Check each stuck session in the **Activity** tab. A **Queued** session receives its next spawn request on its own. A **Failed** session needs an Owner to select **Retry** on it, or its user to send it a new message. Self-hosted environments are in public beta on Team and Enterprise plans.